A `404` on a retried deletion of a Plugin installation setting signals that the setting no longer exists. The retry itself is the right reaction to a `503` carrying `x-should-retry: true`: pause for a second or two, then repeat the DELETE request. That `503` can appear when simultaneous installation-setting writes target one Plugin. This retry pattern applies to the Claude API's Remove Plugin Installation Setting endpoint, `DELETE /v1/organizations/plugins/{plugin_id}/installation_settings/{target}`, which Claude Enterprise organizations use.